An executive assistant preparing a board approval learns that she should have a lawyer review it, but the company has none on call and she doesn't know where to look.

The `/written-consent` skill in the corporate-legal plugin of Anthropic's claude-for-legal repository covers this at its Step 4.5 gate, which asks non-lawyer users whether an attorney has reviewed the consent. Anyone who needs an attorney, solicitor, barrister or other authorised legal professional is told to contact their professional regulator for a referral service. The skill lists these bodies:

- In the US, the state bar.
- In England & Wales, the SRA or the Bar Standards Board.
- In Scotland, Northern Ireland, Ireland, Canada or Australia, the Law Society.
- Elsewhere, the jurisdiction's equivalent.

She needs that review because Claude is told to withhold the final signatory-ready draft from a non-lawyer until it receives an explicit yes.